# How to view, switch, close and leave matters with the matter-workspace skill

The AI Governance plugin (`ai-governance-legal`) in Anthropic's claude-for-legal repository includes a matter-workspace skill. A matter workspace keeps one client's or engagement's context separate from every other. Each matter has a folder, `matters/<slug>/`, where the slug is a lowercase, hyphenated name. The `Active matter:` line in the practice-level CLAUDE.md records which matter is current.

**See your matters.** Run `/ai-governance-legal:matter-workspace list`. The skill tells Claude to enumerate `matters/*/matter.md`, read each file's front-matter or first few lines to get the status, and print a table with these columns:

| Slug | Client | Matter type | Status | Opened | Active |
|---|---|---|---|---|---|

An asterisk (`*`) marks the active matter. If `_archived/*` holds any matters, they appear under a separate "Archived" heading.

**Change the active matter.** Run `/ai-governance-legal:matter-workspace switch <slug>`. Claude is told to check first that `matters/<slug>/matter.md` exists, and to offer `/ai-governance-legal:matter-workspace new <slug>` if it does not. It then edits the line to `Active matter: <slug>` and shows the `matter.md` summary so that you can confirm you are on the right matter.

**Close a matter.** Run `/ai-governance-legal:matter-workspace close <slug>`. The steps are to confirm that `matters/<slug>/` exists, append a "Closed" entry with today's date to `matters/<slug>/history.md`, and move the folder to `matters/_archived/<slug>/`. When the closed matter was the active one, `Active matter:` becomes `none — practice-level context only`.

**Work outside any matter.** Run `/ai-governance-legal:matter-workspace none`. This sets `Active matter:` in the practice-level CLAUDE.md to `none — practice-level context only`, and the skill has Claude confirm the change with you.